`sslmode=verify-full` is the setting on the store connection in the Claude apps gateway AWS Terraform module (anthropics/claude-code, `examples/gateway/aws/terraform`). The store is the gateway's RDS for PostgreSQL database. The connection verifies against the RDS CA bundle that is baked into the gateway's container image. A second setting, `rds.force_ssl=1`, complements it by enforcing TLS on the server side.